Opening a status page that takes no secret, or stopping requests to a host, is handled in Claude Tag by adding a domain entry to a bundle. Blocking a host this way does not cover every request. Two kinds of traffic, plain HTTP requests and Claude's fetch tool, are governed by the network access of the environment, not by the bundle's block entry. Organizations on a Claude Enterprise plan can create these allow and block domain entries through the beta Claude Tag API.